A new object showing up in the platform's bucket, minutes after a trial call, is the sign that Enterprise Frontier Safeguards (EFS, beta) is working on Claude Models on Google Cloud (Google managed). Hold real traffic until that sign appears. If the trial call instead returns `storage_bucket_required`, check whether EFS has been turned on for the project and whether the bucket for that region has reached active status. The place to look for the file is `slab/`, listed like this:

```bash
gcloud storage ls --long --recursive gs://YOUR_BUCKET_US/slab/
```